The manager of a university core facility has been asked by several labs whether Anthropic's AI workbench for research deserves a look. He wants to watch it working and hear its makers answer questions before he replies, and he needs something that fits around his own schedule.

Anthropic offers a webinar that suits this: "Claude Science AMA: How to accelerate scientific discovery." It is available on demand on claude.com. In it, the product team behind Claude Science, which Anthropic describes as the AI workbench for every stage of scientific research, gives live demos and holds an open Q&A on how to accelerate scientific discovery. The featured speakers from Anthropic are Alexander Tarashansky, PhD, Claude Science Lead Engineer, and Araba Koomson, Account Executive. Faith Ogundimu, a PhD candidate at RCSI and a Claude Science hackathon winner, is also a featured speaker.